A placeholder rate in Claude for Manufacturing is a marked value the plant recorded at onboarding with its assumption, and it is valid for pricing:

```markdown
- **Labor rate:** placeholder 62.00/hr - assumed from the FY25 budget, not confirmed
```

Skills price on it, label every affected line and the cost sheet "placeholder rate — not confirmed", and keep the item on the gaps list by name. It is not a sensitive value, so it may sit in the readable config, the gaps list and the setup summary. When the real value arrives, the rate becomes confirmed (or set in environment) and drops off the gaps list.